For product analytics, Amplitude and Pendo are the tools with included MCP servers in Anthropic's product-management plugin, part of the knowledge-work-plugins repository. Mixpanel, Heap and FullStory appear as other options rather than included servers. In the plugin's files, whichever analytics tool the user connects is referred to by the placeholder `~~product analytics`.